**Standard BAA versus negotiated BAA for the Claude API: how does the process differ?**

The standard business associate agreement (BAA) is self-service for eligible organizations. An organization admin opens the Data privacy page in the Claude Console, at `platform.claude.com/data-controls/privacy`, then reviews and executes Anthropic's standard BAA to enable HIPAA readiness. If you can't open that page or can't find the option, ask an organization admin to enable it for you.

A negotiated BAA follows a different route: contact the Anthropic sales team at `https://claude.com/contact-sales`. Before enabling HIPAA readiness, note that it is enforced across the whole organization, so workloads that don't require it belong in a separate organization.